Before publishing his first Claude Code plugin, Kwame wants to know whether the MCP servers it bundles will all load. He is worried about an entry that disappears without any error once a user installs the plugin.

Running the plugin validator answers that, because Claude Code 2.1.281 added MCP server checks to it:

```bash
claude plugin validate
```

The command now reports three kinds of problem. It lists `.mcp.json` entries that would be silently dropped at load, which is the case Kwame fears. It flags `${user_config.*}` references that were never declared. It also points out insecure URLs. Kwame can read the report, fix his `.mcp.json` and declare any missing config references before anyone else installs the plugin.